`fallbacks: "default"` leaves the choice of retry model to server-side fallback, the beta feature that retries refused requests on platforms that support it. Under this setting, the category of the refusal decides which model is used, and some categories have no fallback model at all. The alternative is to name the fallback models directly. For Claude Opus 5.6 requests, that list can include `claude-opus-5-5`.